**Q: I'm new to this role, and we've never written down a risk framework or a threshold for reporting matters up. I've heard I can still get through the litigation-legal setup without one. True?**

True. The `cold-start-interview` skill in the litigation-legal plugin from anthropics/claude-for-legal sets its tone as "socratic, not checklist." If you have no articulated risk framework or reporting threshold, the skill tells Claude to name the gap rather than rush past it, then offer two options: think it through together now, or leave a `[PLACEHOLDER]` in the practice profile (the CLAUDE.md file the interview writes) to fill later.

The skill notes that for users without a written framework, the interview is often what forces them to articulate one, and it tells Claude to lean into that.